To have the `main` branch of a repository waiting in the container when a Claude Managed Agents session begins, describe the repository at session creation. A Python dictionary gives the address as `"url": "https://github.com/owner/repo"`, the GitHub Personal Access Token as `"authorization_token": os.environ["GITHUB_TOKEN"]`, and the branch as `"checkout": {"type": "branch", "name": "main"}`. Omitting `checkout` selects the repository's default branch. The dictionary is marked `"type": "github_repository"` and passed inside the `resources` list of `client.beta.sessions.create`.